`ImageBlockParam` and `DocumentBlockParam` each offer `from_file_id` in the Anthropic Rust SDK, and the two serve different kinds of Files API uploads. `ImageBlockParam::from_file_id` refers to an uploaded image inside a message to Claude. `DocumentBlockParam::from_file_id` refers to an uploaded document such as a PDF. The document form looks like this, where `file` is the result of `client.files().upload(...)`:

```rust
DocumentBlockParam::from_file_id(&file.id).into()
```